Each slide in a lobby display shows between three and five notable constants, and the Ruby service behind it gets them from Claude. The developer's first instinct is to write the size limits inside the brackets, next to the element type.

They belong one level out. For structured outputs (schema-shaped JSON from Claude), the Claude Ruby SDK declares a typed array with `Anthropic::ArrayOf[T]`, where `T` is the element type. Array-level constraints, `min_items:` and `max_items:`, are keywords of the `required` or `optional` call and are never given to `ArrayOf`.

```ruby
class FamousNumber < Anthropic::BaseModel
  required :value, Float
end

class Output < Anthropic::BaseModel
  required :numbers, Anthropic::ArrayOf[FamousNumber], min_items: 3, max_items: 5
end
```

In that declaration, `Anthropic::ArrayOf[FamousNumber]` states what each element is, while the keywords after the closing bracket give the lower and upper bounds on the list's length.